If Claude's to-do checklist in Claude Code stays empty, one possible reason is that the session lacks the task-tracking tools. Not every session has them by default, and without them the task list never fills with the items Claude would use to plan multi-step work. To enable the tools in such a session, launch Claude Code with the environment variable `CLAUDE_CODE_ENABLE_TODO_TOOLS=1` set.